**Q: `sessions.create` wants an `environment_id`. Where does that value come from, and how will I recognize it?**

In Claude Managed Agents, you get it by creating an environment first. With the Python SDK, a cloud environment looks like this:

```python
environment = client.beta.environments.create(
    name="my-dev-env",
    config={
        "type": "cloud",
        "networking": {"type": "limited", "allow_package_managers": True, "allow_mcp_servers": True},
    },
)
print(environment.id)  # env_...
```

The call takes a `name` and a `config`. Here the config's `type` is `"cloud"`, and its `networking` block uses the `"limited"` type with both `allow_package_managers` and `allow_mcp_servers` set to `True`. The returned `environment.id` has the form `env_...`, and that is the string you pass as `environment_id` when starting a session.